An operations engineer keeps an inventory of every add-on his company's marketers use. Before a retail advertising add-on goes on the list, he needs the exact names of the tools it exposes.

The Claude marketplace listing for Adspirer Retail Media Ads names eight tools:

```
activate_ad_accounts
amazon_ads_read
amazon_ads_write
get_connections_status
get_tool_schema
get_usage_status
walmart_ads_read
walmart_ads_write
```

Four of the names form read and write pairs, one pair per retailer: `amazon_ads_read` with `amazon_ads_write`, and `walmart_ads_read` with `walmart_ads_write`. This fits the plugin's stated full campaign read and write access for Amazon Ads and Walmart Connect. The other four are `activate_ad_accounts`, `get_connections_status`, `get_tool_schema` and `get_usage_status`. The engineer can record all eight names exactly as written.